Running code is what attendees are promised at the end of one Code with Claude workshop, along with a cupcake. To get there, each participant builds a working agent, after first provisioning Claude in Microsoft Foundry and using Claude Code to connect it to a real Model Context Protocol (MCP) server. The format is hands-on, so attendees carry out these steps themselves. This workshop is the Code with Claude session on building agents in Microsoft Foundry.